**Q: I handle onboarding for our Retool workspace and would love to do some of it from Claude. What does the Retool plugin offer for people and invitations?**

The Retool plugin in the Claude marketplace lists eight tools in this area. Two concern users: `retool_list_users` and `retool_get_user`. Six concern user invites:

- `retool_create_user_invite`
- `retool_list_user_invites`
- `retool_get_user_invite`
- `retool_delete_user_invite`
- `retool_set_user_invite_attribute`
- `retool_delete_user_invite_attribute`

Four of the invite tools are named for creating, listing, getting and deleting invites, and the last two for setting and deleting an invite attribute. The Retool listing names managing users as something you can do directly from Claude Chat or Code.